Airtree, a venture firm, used Claude Cowork to build a board prep workflow, according to Anthropic's post of April 9, 2026. The workflow pulls from a portfolio company's Drive, Slack updates and competitor news. That material is cross-referenced against the previous prep. Anthropic included Airtree among its examples of how organizations use Cowork.